The CoCounsel Legal connector for Claude, which gives CoCounsel Legal subscribers access to Westlaw Deep Research, lists two links in its README. Documentation is at https://legal-mcp.thomsonreuters.com/docs/connector-guide. Support is reached by email at cocounselsupport@tr.com. The README itself sits in Anthropic's claude-for-legal GitHub repository, under external_plugins/cocounsel-legal.